**The `metrics`, `logs`, and `traces` switches on a gateway destination**

`metrics`, `logs`, and `traces` are per-destination switches under `telemetry.forward_to` in the Claude apps gateway's `gateway.yaml`. Every destination opts into each signal independently, and the default is metrics only. Metrics are aggregate counters: token counts, cost, session counts. Logs and traces are more sensitive, because they can carry full Bash commands, tool inputs, and file paths from a developer's machine. Turn those two on only where the destination has the access controls and retention policy that such data warrants.

```yaml
telemetry:
  forward_to:
    - url: https://otel-collector.internal.example.com
      metrics: true
      logs: false
      traces: false
```